**We moved to Claude Platform on AWS and I can't find the Workspace Admin role. How do I let a team add its workspace to a telemetry destination?**

The Console on Claude Platform on AWS doesn't have that role. Your IAM policy takes its place: it determines who can add a workspace to an OpenTelemetry destination or remove it, and who can manage destinations in general. If the team uses the Admin API, it signs requests with AWS credentials and sends them to `https://aws-external-anthropic.{region}.api.aws`. Each request has a scope limit: it can include only workspaces that belong to your AWS account and are in the Region that the request goes to.